**Is it acceptable to provision Managed Agents resources from Go code?**

*We can't use `ant apply` for one case: our provisioning program has to build a Claude Managed Agents agent and environment from values it computes at run time. Is the SDK route supported?*

It is. Creating resources in Go with `client.Beta.Agents.New` and `client.Beta.Environments.New` is the fallback for exactly this case, when you must provision programmatically. The recommended default remains version-controlled definition files synced with the `ant apply` CLI command.

Where the call runs matters. In production, run the create call during setup, such as your provisioning program, and never in the request path. Agents are persistent, so save `agent.ID` when setup finishes. The code that serves users reads that ID and passes it to each `client.Beta.Sessions.New` call.